**MCP Apps Working Group and file input descriptors**

The MCP Apps Working Group is one of the related groups that the Model Context Protocol (MCP) File Uploads Working Group coordinates with. The link is that embedded app UIs may surface file pickers of their own. The File Uploads charter states that the file input descriptor format, the schema-level way of declaring a file input, should be reusable in that embedded context.